When a Claude Tag bundle should no longer apply in some part of Slack, the admin opens the bundle's page and finds the place, meaning **Slack**, a workspace, or a channel, under **Where it applies**. Switching that place off and selecting **Save changes** ends the bundle's reach there. Workspaces and channels offer a second route, also followed by **Save changes**: the row menu item named **Remove from bundle**.